An operations analyst at a delivery company has calculated the on-time rate for last quarter. The query ran without errors, but she has only one calculation behind the number and wants independent evidence that it is right.

Five cross-validation techniques appear in the `/validate-data` skill of Anthropic's Data Analyst plugin, as part of its result sanity checking:

1. Calculate the same metric two different ways and verify that they match.
2. Spot-check individual records by picking a few specific entities and tracing their data manually.
3. Compare to known benchmarks such as published dashboards, finance reports or prior analyses.
4. Reverse engineer the result.
5. Run boundary checks.

In her case, that means recomputing the rate by a second method, tracing several parcels by hand, comparing with last quarter's report, rebuilding the total from its components, and filtering to a single day to see whether that result is sensible.